**Why is my Claude Code session cost 10% above what list price gives me?**

*I multiplied the token counts by list prices myself and came out lower than `/usage`. Does this affect my budget flag too?*

One thing to check is whether your responses are billed at the data residency rate. When a Claude API response is billed at that 1.1× rate, Claude Code takes the list price of that response's tokens and multiplies it by 1.1 in the session cost figure shown by `/usage`.

The adjusted amount carries over to two other places. The cost field of the Claude Code status line shows the same total, and it is the multiplied figure that counts toward `--max-budget-usd`. The session cost remains a local estimate, not authoritative billing.